A person who has only a phone in hand, or who is sitting at a web browser, may want to set Claude going on a delegated job or see how one is coming along. Both actions, starting a task and checking on it, are possible from a phone or any browser with Claude Cowork, Anthropic's product for delegating multi-step work to Claude.